Does pointing a `workspace:developer` federation rule at a service account with the `admin` role give the token Admin API access? No: the token reaches the Claude API in that rule's workspace and nothing further, since the scope caps it below the role. In Workload Identity Federation, the account's `organization_role` (`developer` or `admin`) decides which scopes are grantable, and the token receives only what role and scope have in common. The cap itself is the rule's `oauth_scope`.